Making changes through the beta Claude Tag API has to be enabled for the organization. Where it is not, the API answers with status 403. This cause concerns the organization and has its own code, separate from `api_key_scope_missing`, which reports a key that lacks a needed scope such as `write:claude_tag`. The code for changes not being enabled is `claude_tag_writes_not_enabled`.